**Do I need to generate the RoleDigest myself before deploying the EFS CloudFormation stack?**

No, it's already there. The Claude Console's **Connect storage** dialog gives you a deploy command for Enterprise Frontier Safeguards (EFS, in beta) customer-owned storage on Amazon S3 with your values filled in. `RoleDigest`, a 20-character value, is one of them, and it forms part of the stack's name:

```
anthropic-storage-<RoleDigest>
```

Run the command exactly as the dialog shows it. The template refuses every other stack name, so adding a team prefix or an environment suffix won't work.

You'll know the deploy succeeded when the command prints `Successfully created/updated stack` along with your stack's name. If it fails, the customer-owned storage troubleshooting page is the next stop.